A wedding-planning chatbot has a rule that pauses a marketing experiment once daily Claude spending passes $50. On its first day the rule trips, because the script compared a returned value of `"1250"` with 50.

The value came from `/v1/organizations/cost_report`, the cost endpoint of the legacy Usage and Cost API for Claude Console organizations. Every cost there is in USD, but it is reported in the lowest unit, cents, and it arrives as a decimal string. So `"1250"` means $12.50, well under the limit. The script needs two steps: parse the string as a decimal number, then either divide by 100 to get dollars or express the threshold in cents, which makes $50 equal to 5000.